**My Claude organization webhook endpoint is already registered. Can I add more event types to it later, and where's the complete list?**

Yes. The types that an endpoint receives are the ones named in its `enabled_events` field, and you set that field either when creating the endpoint or when updating it. To subscribe to something new, update the endpoint so that `enabled_events` contains the additional type.

Organization webhooks (beta on the Claude API) include three groups: user profile events, whose delivery isn't live, encryption key events, and customer-owned storage events. Those three aren't the whole set. Other event types appear under `enabled_events` in the API reference for creating an endpoint, so look there if the one you want falls outside these groups.